**I'm new to quality work. If the root-cause-capa skill can't find any earlier record of a defect, I assume it's safe to call it a one-off. Is that right?**

That assumption is mistaken. The root-cause-capa skill in the Claude for Manufacturing plugin states that "Absence of recurrence is not evidence of a one-off." When no prior history exists, the skill has Claude say so and draw no conclusion that the defect is isolated. A related case arises when the plant's quality document library is unavailable. The recurrence check, which looks for repeats of the problem, does not run at all, and the result is reported as `no_searchable_history`. That value is never read or reported as a first occurrence.